**Our Claude Tag environment allows all network access, yet a `POST` to `example.com` gets blocked. We do have a domain entry there that permits only `GET`. Shouldn't the environment setting win?**

Not in this case. Once you allow only some methods or paths on a domain, the environment's network access no longer applies to the requests that Agent Proxy, the sandbox's network boundary, receives for that domain. Your `GET`-only entry for `example.com` therefore blocks `POST` there, even though the environment allows everything. To let the `POST` through, the domain entry has to allow that method. A `*` entry behaves differently: limiting the methods or paths on a `*` entry leaves the environment's network access in effect.